**Running reports without developer skills**

Staff who have no developer skills can now run reports and answer questions for themselves with Claude, according to a director at the humanitarian organization Prosper Global. These were questions, in her words, "that they would not have been able to self-serve before." The director is Emily Joy, who works on Prosper Global's corporate partnerships team, and her account is given in the Claude customer story about the organization.